A token endpoint that insists on client credentials can't serve agents in Claude Managed Agents, whose token requests arrive with a signed JWT and no client ID or client secret. The endpoint needs to handle unauthenticated RFC 7523 JWT bearer requests and expose the JWT header and claims to your checks. In the metadata, list `urn:ietf:params:oauth:grant-type:jwt-bearer` under `grant_types_supported`. You may also put `urn:ietf:params:oauth:grant-profile:wag` under `authorization_grant_profiles_supported`, which announces the beta, request-only feature by its name: workload authorization grants.